An offer envelope in DocuSign keeps the status "Draft" until the user acts, because Claude saves it without sending, hands back the draft URL and asks the user to review before confirming Send. Success is judged by whether the user can open that draft, find the signature placed correctly and send it with one click. These pass criteria close the worked example of the job-post-builder skill, part of Anthropic's Small Business plugin.